A small team builds an internal staff directory in TypeScript and wants one screen showing everyone who belongs to their Anthropic organization. The developer has started sketching a helper that requests a batch, remembers where it stopped, and asks for the next batch until nothing comes back.

That helper is unnecessary. Organization members come from Claude Platform's Admin API, which the TypeScript SDK exposes under `client.beta.organization` in releases from August 26, 2026 on. The members call is `client.beta.organization.users.list({ limit: 10 })`, and a `for await` loop over its result auto-pages, meaning it requests later pages as the loop reaches them.

```typescript
for await (const user of client.beta.organization.users.list({ limit: 10 })) {
  console.log(user);
}
```

With this loop the directory receives each member in turn, whichever page that member arrives on.